**A column that can't be filled in**

A product manager at an architecture firm asks for a dashboard column showing which of Claude's network rules need someone's go-ahead. The developer searches the JSON for a flag and finds none.

No such flag exists in the Claude Tag API, which is in beta and open to Claude Enterprise organizations only. A domain entry (a Bundle's rule that allows or blocks requests) with an approval requirement appears as a block entry, with the action `{"type": "block"}`, and it refuses requests as a block entry does. Because the API can't set approval requirements, the entry's `read_only` field is `true`, and updates or deletes return `400` with `domain_read_only`.

No field separates it from other read-only block entries. The dashboard can accurately label all of these rows "read-only block, may require approval", and it should treat their requests as refused.